**Q: How do I give Claude Code a specialist helper with its own instructions and toolset? Bonus: can it remember things?**

What you're describing is a subagent. Define it in a Markdown file under `agents/`. Each `agents/*.md` file is a subagent definition with its own prompt and its own tools.

For remembering, Claude Code has `agent-memory/<name>/`, a directory that holds persistent memory for subagents.

Both exist at two scopes. In a project they are `.claude/agents/` and `.claude/agent-memory/`, which are meant to be committed. Globally they are `~/.claude/agents/` and `~/.claude/agent-memory/`. A subagent with `memory: user` in its frontmatter stores knowledge in the global directory while auto memory is on, and that knowledge persists across all projects.